**Verify reconciled numbers before the board sees them**

Two systems can report different revenue for one quarter, and only one number goes on the slide. In Claude Academy's example, Looker's $4.6M won over the Drive report's $4.2M, since the report was finalized before the Apex revenue closed. Claude Cowork made that choice and recorded the gap in the Excel appendix. The choice still needs human review before the deck is sent. That means opening the appendix's revenue reconciliation tab, comparing Claude's figure with the system the user regards as the source of truth, and spot-checking the slide where it appears.